# How to start the Anthropic Computer Use Demo with the Claude API

The Anthropic Computer Use Demo, a project in the anthropics/claude-quickstarts GitHub repository, gives Claude a desktop to control inside a Docker container. A prebuilt image is published as `ghcr.io/anthropics/anthropic-quickstarts:computer-use-demo-latest`. The container can reach Claude through the Claude API, Bedrock or Vertex; these steps use the Claude API. Computer use is a beta feature, and the demo's README cautions that it poses risks distinct from standard API features or chat interfaces.

**Step 1. Get a key.** Your API key is in the Claude Console at https://console.anthropic.com/.

**Step 2. Export the key and launch the container.**

```bash
export ANTHROPIC_API_KEY=%your_api_key%
docker run \
    -e ANTHROPIC_API_KEY=$ANTHROPIC_API_KEY \
    -v $HOME/.anthropic:/home/computeruse/.anthropic \
    -p 5900:5900 \
    -p 8501:8501 \
    -p 6080:6080 \
    -p 8080:8080 \
    -it ghcr.io/anthropics/anthropic-quickstarts:computer-use-demo-latest
```

**Step 3. Keep the volume mount.** The container saves settings such as the API key and the custom system prompt in `~/.anthropic/`. The `-v` line mounts that directory from the host, which makes those settings persist from one container run to the next.

**Step 4. Connect.** With the container running, point a browser at http://localhost:8080. That address shows the combined interface, with the agent chat and the desktop view together. The other three published ports offer narrower access:

- http://localhost:8501 shows only the Streamlit interface, the app for interacting with the agent loop.
- http://localhost:6080/vnc.html shows only the desktop.
- `vnc://localhost:5900` accepts a direct connection from a VNC client.